Claude for Microsoft 365 is listed in Anthropic's Claude Science product guide as best for in-place drafting, redlining and review across the Microsoft suite. Redlining means marking up edits to a document. The guide names medical writing, regulatory and clinical operations staff as the primary users. In its example, a regulatory writer can redline a Module 2 summary (part of a regulatory submission) with tracked changes and turn the gap analysis into a slide without leaving the app.